# Glossary of message thread helper terms

Anthropic's SDKs wrap message threads (a Messages API beta, header `message-threads-2026-08-12`, which stores a conversation server-side so each turn sends only new messages) in a helper object, written `thread` here. Python spellings come first.

**Append.** Adding messages to the conversation without sending anything. `thread.append(...)`; `thread.Append(...)` in C# and Go; `$thread->append(...)` in PHP.

**Conversation.** Everything said so far, available as `thread.messages`. C# has `thread.Messages`, Go `thread.Messages()`, Java `thread.messages()`, and PHP `$thread->messages()`.

**Fork.** A copy of the thread made by `thread.fork()` (`thread.Fork()` in C# and Go, `$thread->fork()` in PHP, `thread.fork` in Ruby). Making the copy costs no request. The fork's first turn uploads the full conversation as a new create request, and from then on the two threads do not affect each other. A fork takes the entire conversation; it cannot branch from an earlier response.

**Previous message ID.** The response `id` from which the next turn continues: `thread.previous_message_id`. TypeScript exposes `thread.previousMessageId`, C# `thread.PreviousMessageID`, Go `thread.PreviousMessageID()`, Java `thread.previousMessageId()`, and PHP `$thread->previousMessageId()`.

**Thread tool runner.** A beta tool runner that works on this particular thread. Python calls `thread.tool_runner()`, Ruby `thread.tool_runner`, TypeScript and Java `thread.toolRunner()`, and PHP `$thread->toolRunner()`. C# and Go take the tools as an argument: `thread.ToolRunner(tools)` and `thread.NewToolRunner(tools)`.

**Update.** A field change made with `thread.update(...)`. It contacts no server and stays in force for all later turns, not just the next one. After the thread's first response, an update cannot be used to change `system`, `tools`, or a fixed field.